**Listing and creating tickets for a Zoom event**

To see the tickets for an event in the Zoom Events API, an integration sends a GET request to that event's `tickets` path. To create tickets, it sends a POST request to the same path. With the base URL `https://api.zoom.us/v2` in front, the requests look like this:

```
GET  https://api.zoom.us/v2/zoom_events/events/{eventId}/tickets
POST https://api.zoom.us/v2/zoom_events/events/{eventId}/tickets
```

The Zoom plugin's Events reference, in Anthropic's knowledge-work-plugins repository, gives the listing call the operation ID `getTickets` and the creation call the operation ID `createTickets`.